Before PRs and lines of code shipped with Claude Code assistance can show up in the analytics dashboard, a Claude for Teams or Claude for Enterprise organization has to connect GitHub. The work is split. Installing the Claude GitHub app from github.com/apps/claude falls to a GitHub admin. At claude.ai/admin-settings/claude-code, an Owner switches on Claude Code analytics and "GitHub analytics", authenticates with GitHub, and picks the GitHub organizations to analyze. The result is contribution metrics, a public beta limited to github.com repositories that organizations with Zero Data Retention or customer-managed encryption keys cannot use.